Owen, a support lead, is writing a short guide for his team on asking Claude to look up records in the company's internal API. His draft says "message Claude anywhere in Slack", and an admin flags the line.

The admin is right. The API is reached through a Claude Tag federated connection, in this case an authorization server connection, where Claude exchanges a short-lived identity token for an access token. Federated connections work only in agent sessions, such as a Slack channel; the agent is Claude's identity in one channel. They don't work in personal sessions, such as a direct message with `@Claude`, which run under a person's own account. A request from there is blocked with HTTP 403. Owen rewrites the line to send teammates to a channel where the connection applies.